Real estate investors who want to underwrite a deal or look up investing material while working in Claude can do both with a single plugin. The Claude marketplace lists it under the name BiggerPockets, with the summary "Underwrite real estate deals and search BiggerPockets' investing library." Its stated purpose is to bring real estate investment analysis into Claude. A user adds it to Claude and connects by signing in with a BiggerPockets account.